The `match` block of an Anthropic federation rule compares two claims in a JWT-SVID, the signed token that SPIFFE issues to a workload: `sub`, which holds the SPIFFE ID, and `aud`, the audience that the spiffe-helper sidecar was configured to request. This Claude API rule targets a service account for one inference worker:

```json
{
  "name": "spire-inference-worker",
  "issuer_id": "fdis_...",
  "match": {
    "subject_prefix": "spiffe://prod.example.com/ns/inference/sa/worker",
    "audience": "https://api.anthropic.com"
  },
  "target": {
    "type": "service_account",
    "service_account_id": "svac_..."
  },
  "workspace_id": "wrkspc_...",
  "oauth_scope": "workspace:developer",
  "token_lifetime_seconds": 600
}
```